**Editing the roles won't rescue this setup**

A new customer-owned bucket for Enterprise Frontier Safeguards (EFS, in beta) isn't accepted when an earlier setup file gave its roles fixed names like `anthropic-efs-ingest`, however you change those roles. Start over by deleting the storage destination. Choose a new bucket name in **Connect storage** and take the file or values from that dialog; Terraform needs a new folder, with no apply in the old one. Earlier roles may go only when no other bucket uses them. For a bucket that has never passed, **Test setup** shows "Anthropic could not assume the verify role" and says other roles "must have the setup template's trust policy".